Hannah maintains a recipe site's backend and wants to offer keyword lookup as something Claude can call, with a cap on how many results come back.

The MCP TypeScript SDK does this with `server.registerTool`, which takes a name, a configuration object and an async handler. The `build-mcp-server` skill in Anthropic's mcp-server-dev plugin gives this example:

```typescript
server.registerTool(
  "search_items",
  {
    description: "Search items by keyword. Returns up to `limit` matches ranked by relevance.",
    inputSchema: {
      query: z.string().describe("Search keywords"),
      limit: z.number().int().min(1).max(50).default(10),
    },
    annotations: { readOnlyHint: true },
  },
  async ({ query, limit }, extra) => {
    const results = await upstreamApi.search(query, limit);
    return {
      content: [{ type: "text", text: JSON.stringify(results, null, 2) }],
    };
  },
);
```

`inputSchema` is an object of zod fields, so `limit` is an integer from 1 to 50 that defaults to 10. A tool that only reads data sets `annotations: { readOnlyHint: true }`. The handler returns an object whose `content` array holds a text item, here the JSON results.